The estimate came out slightly too high, so the developer of a workout-plan generator wants to leave the strongest candidate Claude tier out of his cost comparison. He has one projected figure for that tier at low effort and no range around it.

One figure is not enough. In a Claude model × effort cost search, a bare point estimate cannot establish that a tier can't compete, because measured projection errors have run about 2× optimistic and 2.8× pessimistic.

The cost-plausibility screen, which decides which tiers enter the grid, therefore asks whether any projection within the documented error band brings the tier's low-effort cell under the next tier down's medium-effort cell. If one does, the tier stays. Exclusion also requires that no token-economy evidence suggests the tier closes the gap. When in doubt, he keeps the tier in and measures it on his own eval.